A freight-forwarding company's developer is connecting a private repository named `customs-tools` to an agent and has two questions. Where will the files land if he names no location, and which credential does a private repository need?

In Claude Managed Agents (beta), a `github_repository` resource mounts a repository into the session's cloud sandbox. Its `mount_path` (`mountPath` in Java and PHP, `MountPath` in C# and Go) is optional, and the default is `/workspace/<repo-name>`, here `/workspace/customs-tools`. A Python resource entry without it:

```python
{
    "type": "github_repository",
    "url": "https://github.com/org/customs-tools",
    "authorization_token": "ghp_your_github_token",
}
```

Because the repository is private, `authorization_token` (`authorizationToken` in Java and PHP, `AuthorizationToken` in C# and Go) has to hold a token with access to it. This is the personal access token flow that every repository mount uses, whether or not the repository contains skills.